Marek, an application security analyst, notices an orange tag on screen during a scan. He assumes it means a high-severity bug and starts drafting a ticket.

He should check the letter on the tag first. On the map in the `claude-security --tui` view of the Claude Security plugin for Claude Code, orange has two meanings for labels. An orange label with a `C` number is a confirmed candidate, a candidate being a possible flaw that verifier agents vote on.

A colored label with an `F` number is a finding, and its color gives the severity: red is critical, orange is high, yellow is medium and blue is low. Findings show when the scan ends. Marek can read orange as high severity only when the label carries an `F` number.